**Some of the clients hitting my remote MCP server are from 2025 and some speak the newer protocol. A colleague says one SDK v2 handler covers both. Is that true?**

Your colleague is right. In v2 of the MCP TypeScript SDK, the handler that `createMcpHandler(createServer)` returns serves clients on the 2026-07-28 protocol revision and older 2025-era clients from the same server factory. The factory is the `createServer` function that builds your `McpServer`, so you write it once for both groups. The handler uses no sessions for either kind of client, and `createMcpHandler` calls the factory for each HTTP request.